Owen sent Claude two jobs for the online shop code on his laptop: one to restyle the checkout and one to fix tax rounding. When he looked, part of the first change was gone.

In Projects in Claude Code, a public beta on Pro, Max, Ultra, Team, and Enterprise plans, each job is a thread, and threads can run on your computer through Remote Control. Two threads working in one folder at the same time can overwrite each other's changes.

Owen's folder is a git repository, so a remedy is available on the **Allow Claude to work in a folder on your computer** card that Claude shows when it asks to use the folder. He turns on **Worktree** in the folder's options, which gives that thread its own worktree instead of the shared folder, and then clicks **Allow once**. The option depends on the folder being a git repository.